**Flexible template (Template Pattern)**

The flexible template is the looser form of the Template Pattern, the practice of giving a skill a template for its output format. The skill-creator skill's `output-patterns.md` reference, in Anthropic's anthropics/financial-services repository, recommends it for flexible guidance, when adaptation is useful. Its sample presents the format as a default and leaves open-ended placeholders:

```markdown
## Report structure

Here is a sensible default format, but use your best judgment:

# [Analysis Title]

## Executive summary
[Overview]

## Key findings
[Adapt sections based on what you discover]

## Recommendations
[Tailor to the specific context]

Adjust sections as needed for the specific analysis type.
```